A caterer's emails to event planners are approved and logged, and she asks what to do while replies come in. The outreach-composer skill in Anthropic's small-business plugin points to related skills once a sequence is approved, queued or drafted, and every touch is logged.

The natural next step is `crm-autopilot`, tied to the phrase "update the CRM," which keeps the next-step queue current as replies arrive. Two others are nearby: `speed-to-lead` ("leads are going cold") catches responses fast, and `lead-finder` ("find me customers") helps when the current list runs dry.

The skill limits these suggestions. Claude is told to offer at most three and to skip any offer the owner already declined in that session. If the caterer turned down `lead-finder` earlier in the session, it is not offered again.